A market-research agent on Claude Opus 5.6 runs several searches in a row. Partway through, the application tries to raise how hard Claude works, but the developer suspects the next response still used the old setting.

She is using per-message effort on the Claude API, under the beta `mid-conversation-output-config-2026-07-01`. It is a system message with no content, where the ellipsis stands for the effort value:

```json
{"role": "system", "content": [], "output_config": {"effort": ...}}
```

Her suspicion matches the defined timing. The message changes effort for later turns, but when it is placed after a turn made up only of `tool_result` blocks, the change waits. It takes effect at the next user turn that brings new input, such as the analyst's follow-up question. She should plan for that delay in the middle of a tool loop and leave the message where she added it.